During a holiday sale, a retailer's shopping assistant sees its trace exports fail with status 429. A week later a different failure appears, this time with status 413. The developer wonders whether both have the same cause.

They fall into separate groups. The Claude API delivers OpenTelemetry spans to a *destination*, the retailer's OTLP endpoint, and hovering over **Failing** in the Claude Console's **Delivery** column shows the status that came back.

An HTTP error with status 408, 429, or 5xx likely means the endpoint was overloaded, limited the rate of requests, or had an error. The API retries these later, a limited number of times.

A 4xx status other than 401, 403, 404, 408, or 429, such as the 413, likely means the endpoint refused the request, for example because of its size or format. For that group, the developer reviews what the endpoint accepts.